**Minimum contents of an Agent Skill?**

One file: SKILL.md. It is the only file that every Agent Skill, the folder format Anthropic created for packaging domain expertise, must contain. The file has two parts. It opens with YAML frontmatter, a metadata block with two required fields, `name` and `description`. After the frontmatter come Markdown instructions that the agent follows. Anthropic's January 22, 2026 article gives this minimal frontmatter example:

```yaml
---
name: brand-style-guidelines
description: Anthropic's official brand colors and typography…
---
```

The body of instructions sits below the closing `---` line.